**Field stability in the Usage & Cost Admin API**

Anthropic's Usage & Cost Admin API may change its field names and available options as it matures. Production code should always handle unknown values gracefully for that reason. An integration that reads `usage_report/messages` or `cost_report` should keep working when it meets a value that it does not recognize. The official API documentation has the latest field definitions.